A freelance product designer keeps her work in Sketch and wonders whether an AI assistant could look through her design files, help tidy them and turn some of them into code. The Claude marketplace has a listing for this purpose at claude.com/marketplace/plugins/sketch. The Sketch listing connects Claude to Sketch's local MCP server, the server built in to the Sketch Mac app. Through that connection, users can explore their designs, organize their documents, generate code and export assets. The listing page carries an "Add to Claude" link. To begin, the designer has Sketch running with a document open and starts the server from Sketch's command bar by pressing S, typing "MCP" and selecting "Start MCP Server".